A trade journalist covering legal technology wants an executive's own words on why a company settled on one AI model over the alternatives. Max Junestrand, CEO of Legora, gave his reasons in Anthropic's customer story about the company, which builds AI-powered tools for law firms and in-house legal teams. "We have found Claude to be brilliant at instruction following, and at building agents and agentic workflows," Junestrand said. He added: "Claude's exceptional intelligence is what truly sets it apart for us." These are Junestrand's judgments as a customer, and the journalist should attribute them to him. The same story supplies a related measurement: Claude Sonnet 4 scored 18% higher on Legora's proprietary large legal evaluation set, with accurately following complex instructions among the biggest sources of gains.